**Keeping other members from direct-messaging the Discord bot**

Malik runs a busy modding community and has added a bot that forwards messages to Claude Code on his own computer. Hundreds of members can see the bot, and he wants to be the only one sending it direct messages.

Claude Code's Discord channel, an MCP server plugin that pushes messages into a running session (research preview), provides pairing and an allowlist policy. While Claude Code is running with `--channels`, Malik DMs his bot on Discord, and it replies with a pairing code. He enters that code in Claude Code:

```
/discord:access pair <code>
```

To lock down access so that only his account can send direct messages, he follows with:

```
/discord:access policy allowlist
```

Should no code arrive, he checks that he launched with `claude --channels plugin:discord@claude-plugins-official`.